The developer of a screenwriting tool has two items on her list. Solo writers want to get into the product without creating separate credentials, and production studios want the Claude usage in the tool charged to their own company.

Each request matches a different feature powered by Claude Platform OAuth, which is in beta. Signing in with Claude covers the writers: it lets a product's users sign up for and log in to the product with their Claude account. Linked billing covers the studios: it lets a product's customers pay for the Claude usage in that product through their own Claude organization. The first feature concerns how a person enters the product, and the second concerns which organization pays. In both, people use their Claude account to approve what the product asks for.